Deciding whether a Claude model has actually been retired calls for its lifecycle stage, not a calendar comparison. A `deprecated` model whose scheduled date has already passed is overdue for retirement rather than retired. That scheduled date appears in `retires_at`, an RFC 3339 string on items of the `anthropic_models` data source in the Anthropic Terraform provider. It may change up to the moment of retirement, and it reads `null` for `active` models and for any model with no retirement on the schedule.

```hcl
data "anthropic_models" "schedule" {
  model_lifecycle = ["deprecated"]
}

output "retirement_dates" {
  value = { for m in data.anthropic_models.schedule.items : m.id => m.retires_at }
}
```